**Advice column: "Do I need to build an admin tool for my agents?"**

*My team runs several Claude Managed Agents agents. I keep getting requests such as "which sessions failed this week?" and I also want a history of our definitions. Should I write an internal tool?*

Probably not yet, because the `ant` CLI covers three separate needs in your letter.

For the history of your definitions, use `ant apply`. It lets agents, environments and other Claude Managed Agents resources live as files in your repository, where version control tracks them as it does the rest of your code.

For the versions of one agent, a single command is enough, and the ID can come from an earlier one. Here the first agent in the list is captured and passed along:

```bash
FIRST_AGENT=$(ant beta:agents list --transform id --raw-output | head -1)

ant beta:agents:versions list --agent-id "$FIRST_AGENT" --format jsonl
```

For the one-off questions, hand them to Claude Code, which can run `ant` for you provided the CLI is installed and authenticated. Requests like these work in plain English:

- "List my recent agent sessions and summarize which ones errored."
- "Upload every PDF in `./reports` to the Files API and print the resulting IDs."
- "Pull the events for this session and tell me where the agent got stuck," with the session ID included.

Claude Code issues the `ant` commands, parses the structured output and uses what comes back to finish the request, so these tasks require no custom integration code.